**`session.thread_status_terminated` (Claude Managed Agents)**

`session.thread_status_terminated` is a lifecycle event on the primary thread stream of a Claude Managed Agents session (beta). It means that a session thread, the thread in which one agent works, has terminated and accepts no further input. Example causes are that the thread was archived or that it encountered an unrecoverable error. Advisor threads produce the event as well: such a thread terminates when its consultation ends. The event therefore doesn't always indicate a failure.